**On call tonight. A thread resume just failed. How do I tell which playbook to open?**

Look at the `error_code` and HTTP status of the failed continue request. For a Claude API message thread that uses Resumable Messages (beta), they sort into two groups:

- **`error_code` starting with `thread_`:** follow the thread error table for message threads.
- **A `resumption_` code, a 429 error or a 5xx error:** follow Resumable Messages troubleshooting.

While working through a `thread_` error, you may receive a newer response. Treat it as the next response of the same turn. If that response paused, switch to its token from then on and stop using the one you had saved earlier.